Voice mode, a beta feature of the Claude apps on mobile, desktop, and web, lets a user move seamlessly between text and voice inside a single conversation. The earlier context carries over, so nothing is lost at the switch. A user can begin by typing and then continue aloud, or pause the talking to type something specific, such as a URL or a piece of code.